**Q: Where on disk does the ai-governance-legal plugin put matter data?**

Everything lives under `~/.claude/plugins/config/claude-for-legal/ai-governance-legal/`. The plugin comes from Anthropic's claude-for-legal repository, and a matter is one client or engagement, identified by a short name called a slug.

```
~/.claude/plugins/config/claude-for-legal/ai-governance-legal/CLAUDE.md
~/.claude/plugins/config/claude-for-legal/ai-governance-legal/matters/<slug>/
~/.claude/plugins/config/claude-for-legal/ai-governance-legal/matters/_archived/<slug>/
```

The `CLAUDE.md` file at the top is the practice-level profile. Each matter gets its own folder at `matters/<slug>/`. Once a matter is closed, it sits in `matters/_archived/<slug>/`, where it can still be read but is no longer active.